Every Claude conversation has access to a service after the user has connected it. Someone who connects Instacart, for example, will find it available in a later conversation as well as the current one. Anthropic describes this behavior in its Claude changelog entry about fifteen everyday apps, and the feature that provides the link between Claude and the service is called a connector.